An alert fires in a real-estate listing assistant: "search returned nothing." The developer had added a check that flags any web lookup lacking an outcome. The flagged Claude API response contains a call to the agency's own mortgage calculator and, next to it, a web search call with nothing after it.

The check is wrong. The calculator is a client tool, one that the app's code runs, and it appears as a `tool_use` block. Web search is a server tool, one that Claude runs internally, and it appears as a `server_tool_use` block. A single response can contain both, with no result block for the server call. That call is not complete yet, and its result block arrives in a later response.

The app should answer the calculator call with a user message of only `tool_result` blocks and keep the same `tools` array.